Linked billing, which is in beta, can be added by a partner so that customers pay for Claude usage in the partner's product from their own Claude Platform organizations. The partner starts by reading the docs and then creates an OAuth app in the Claude Console. Anthropic reviews that app before it goes live, unless the partner's organization has invoiced billing.